### Counting matches versus counting returned lines (Python Agent SDK)

To get a total for a regular-expression search in the Python Agent SDK, run the `Grep` tool with `output_mode` set to `"count"` and read `numMatches`. That figure normally counts matching lines. It counts matches instead if `multiline` is True and the pattern is able to match a line break. A different number, how many lines came back in `content`, belongs to content mode and is called `numLines`.

```python
def grep_number(output):
    if output.get("mode") == "count":
        return output.get("numMatches")
    if output.get("mode") == "content":
        return output.get("numLines")
    return None
```